Before automating a cleanup across a dozen federation rules, Kwame, an administrator at an agricultural software firm, wants to know which of them his script can handle and which he may have to do another way.

The deciding field is each rule's `oauth_scope`. When the Claude API's Remove Federation Rule Workspace endpoint is called with an OAuth token, it can manage rules whose `oauth_scope` is `workspace:developer` or `workspace:inference`. A rule with any other scope may require a Console session instead.

Kwame sorts his rules accordingly. For the two supported scopes, his script sends `DELETE /v1/organizations/federation_rules/{federation_rule_id}/workspaces/{workspace_id}` to disable the rule for a workspace, using an OAuth access token with the `org:admin` scope; an Admin API key would not be accepted. The remaining rules he sets aside for a Console session.